# Worked Example: One Java Helper, Both Bedrock Endpoints

A team wants to send requests to each Amazon Bedrock endpoint with the Anthropic Java SDK and compare the HTTP details that come back.

**Step 1: dependencies.** One artifact serves both endpoints. It is installed alongside the base dependency. Replacing `anthropic-java` with `anthropic-java-core` is the move for a completely custom HTTP client and has no place here.

```kotlin
implementation("com.anthropic:anthropic-java:3.27.0")
implementation("com.anthropic:anthropic-java-bedrock:3.27.0")
```

**Step 2: two clients.** The endpoint decides the backend class. `BedrockMantleBackend` is for `bedrock-mantle`, and `BedrockBackend` is for the `InvokeModel` API on `bedrock-runtime`. Like the SDK's other platform backends, each can be created with `fromEnv()` or `builder()` and is then handed to `.backend()`. Imports are omitted.

```java
AnthropicClient mantle = AnthropicOkHttpClient.builder()
    .backend(BedrockMantleBackend.fromEnv())
    .build();

AnthropicClient runtime = AnthropicOkHttpClient.builder()
    .backend(BedrockBackend.fromEnv())
    .build();
```

**Step 3: a shared helper.** Putting `withRawResponse()` in front of an HTTP method call gives access to the status code, the headers and the raw body. Here the call returns an `HttpResponseFor<Message>`.

```java
Message send(AnthropicClient client, MessageCreateParams params) {
    HttpResponseFor<Message> message = client.messages().withRawResponse().create(params);
    int statusCode = message.statusCode();
    Headers headers = message.headers();
    System.out.println(statusCode);
    System.out.println(headers);
    Message parsedMessage = message.parse();
    return parsedMessage;
}
```

The helper accepts either client. Callers still receive a typed `Message`, because `parse()` deserializes the response. The prefix is not limited to creating messages; any HTTP method call in the SDK accepts it.